**Identifying an MCP tool by server and name during approval (Managed Agents, Rust)**

An approval rule for MCP tool calls in a Claude Managed Agents session (beta) can consider which server a tool comes from as well as what it is called. The Rust stream event supplies both: besides `id`, `name` and `input`, `AgentMcpToolUse` has `mcp_server_name`. The arm below combines the two strings before calling `approve`, your rule, and `confirm`, your closure that sends a `user_tool_confirmation`.

```rust
use anthropic::types::beta::sessions::events::{
    BetaManagedAgentsAgentEvaluatedPermission as Permission,
    BetaManagedAgentsStreamSessionEvents as Event,
};

match event {
    Event::AgentMcpToolUse(call) if call.evaluated_permission == Some(Permission::Ask) => {
        let name = format!("{}/{}", call.mcp_server_name, call.name);
        confirm(&call.id, approve(&name, &call.input)).await?;
    }
    _ => {}
}
```